**Generating the close packet PDF summary**

The Close Packet Format Reference, part of the month-end-prep skill in Anthropic's small-business plugin, describes how to produce the packet's one-page PDF summary. When running a script, it says to use the `xlsxwriter` or `reportlab` Python library. Alternatively, Claude can be instructed to render the content and export it through the Desktop connector's print-to-PDF capability. If a script isn't available, the user can also print the PDF from the P&L sheet of the xlsx workbook.